An investigator looks for personal-care guidance among Washington's Medicaid billing guides and for a laboratory chapter in Arizona's billing manual, and wants to know why both are hard to locate. The state Medicaid policy checklist in the fraud-detection skill of Anthropic's anthropics/healthcare repository notes each case.

Washington's HCA lists its Apple Health billing guides on a single accordion index of 176 dated PDFs named `*-bg-*.pdf`. However, NEMT (non-emergency medical transportation) is brokered, and HCBS (home- and community-based services) and personal care fall under DSHS rather than HCA. Arizona's AHCCCS FFS Provider Billing Manual consists of 29 per-chapter PDFs and has no standalone lab chapter. The checklist names the AMPM as that manual's coverage-policy companion.